The Alpha Vantage MCP Server covers macroeconomic data in addition to market prices. This Claude marketplace plugin provides economic indicators such as GDP (gross domestic product), CPI (the consumer price index), inflation, unemployment, treasury yields and the federal funds rate, all of which can be checked once it is added to Claude.